**A reviewer flagged `workspace_id` in my EFS onboarding script as leftover Claude Platform code. Should I delete it?**

*We run Claude Models on Google Cloud (Google managed), and she says workspaces play no part there.*

Keep the parameter. Your reviewer is right about one thing: with Enterprise Frontier Safeguards (EFS, in beta) on Google Cloud, your Google Cloud project separates EFS traffic from your other traffic. A workspace only does that job on Claude Platform.

The argument is still needed, though. Each end customer (a customer you serve Claude to) gets a user profile in your Anthropic organization, and the call that creates it, `client.beta.user_profiles.create` in the Python SDK, takes a `workspace_id`. The value to pass is the ID of your default Anthropic workspace, something like `wrkspc_01JwQvzr7rXLA5AGx3HKfFUJ`.